To check how many days of data Claude Code's retention cleanup sweep was set to keep, and whether that number was configured, read two attributes of the `claude_code.retention_sweep` OpenTelemetry event (v2.1.227 or later). The number is the merged `cleanupPeriodDays` after any `settings.read` hook change, or `30` when the key is left unset; for a skipped sweep it is the period that would have applied, based only on readable settings sources. That number is `period_days`. The fallback to `30` is flagged by `used_default` being `"true"`, and otherwise it reads `"false"`.